**Response streaming**

Response streaming is a way of receiving Claude's output through the API in pieces instead of all at once. Text reaches the user chunk by chunk while Claude is still generating it. Streaming addresses the delay of standard responses, where a chat application shows nothing until the full reply is finished, which can take 10-30 seconds. Because words start to appear on screen early, a chat application that streams feels much more responsive to the person using it.